If prompts sent to Claude keep turning out larger than the planned token budget said, check which tokenizer produced the plan. An error that always points toward too few tokens, at roughly 15-20% for typical text and much more for code or non-English material, matches the behavior of `tiktoken`. That tokenizer is OpenAI's, and its estimates are wrong for Claude. The fix is to recount through `POST /v1/messages/count_tokens` on the Claude API.